# Worked example: bumping a dependency in anthropic-sdk-java

A contributor to the Anthropic SDK for Java (repository anthropics/anthropic-sdk-java) raises the version of a library in `gradle/libs.versions.toml`. The repository builds with Gradle, so the contributor runs the usual command, which installs the required dependencies and builds the project:

```sh
$ ./gradlew build
```

The build fails, and the cause is dependency locking. Each module in the repository, and `buildSrc` as well, pins its resolved dependency graph to a `gradle.lockfile` that is checked in. Locking runs in strict mode, which means the build fails whenever a configuration is resolved without matching lock state. A version bump in `gradle/libs.versions.toml` is one way to end up in that state, and adding a new dependency is another.

The fix is to regenerate the lockfiles:

```sh
$ ./scripts/lock
```

The updated `gradle.lockfile`s are then committed alongside the dependency change.

Suppose the upgrade also required edits to some Kotlin and Java source files. The repository formats Kotlin with ktfmt and Java with palantir-java-format, and it uses detekt for static analysis. Two scripts cover this work, the first for formatting and the second for linting:

```sh
$ ./scripts/format
$ ./scripts/lint
```

The finished change contains the edited version file, the regenerated lockfiles and the formatted sources.